`skills-qa` is a skill in the Legal Builder Hub plugin from Anthropic's `claude-for-legal` repository, and both it and the plugin's installer scan community skills for prompt-injection patterns. The scans look for override or authority claims, out-of-scope reads and writes, external URLs, hidden unicode, shell execution and credential asks. They are explicitly labeled as AI-heuristic scans. According to the plugin's README, "a clean scan is not a security audit, it is a prompt to read the text yourself."